Volunteers for a bird survey upload messy CSV files, and the organizer's Go program should let Claude work on them with shell commands. The developer has begun hand-writing a schema for a custom "run command" tool.

The Claude API has a bash tool, and the Anthropic Go SDK gives it a dedicated variant. The `Tools` field of `MessageNewParams` holds `ToolUnionParam` values, each a union in which only one `Of` field can be non-zero. For bash, that field is `OfBashTool20250124`, and it takes a pointer to `ToolBash20250124Param`:

```go
params := anthropic.MessageNewParams{
	Model:     anthropic.ModelClaudeOpus5_6,
	MaxTokens: 1024,
	Messages: []anthropic.MessageParam{
		anthropic.NewUserMessage(anthropic.NewTextBlock("Count the rows in sightings.csv")),
	},
	Tools: []anthropic.ToolUnionParam{{
		OfBashTool20250124: &anthropic.ToolBash20250124Param{
			Type: "bash_20250124",
			Name: "bash",
		},
	}},
}
```

`Type` is the string `"bash_20250124"` and `Name` is `"bash"`.